# Deciding what follows a failed project or file delete (Python)

In the new projects experience, two Compliance API deletes can return a 503 of type `overloaded_error` with a code in `error.details.error_code`:

- `DELETE /v1/compliance/apps/projects/{project_id}` on a project
- `DELETE /v1/compliance/apps/chats/files/{claude_file_id}` on one of that project's files

| Code | `x-should-retry` | Action |
| --- | --- | --- |
| `deletion_not_run` | `true` | Retry with exponential backoff; it can last a while |
| `deletion_not_run` | `false` | Stop; a retry gets the same answer |
| `organization_data_location_unknown` | always `false` | Stop |

This Python function takes the status, headers (lowercase names) and parsed JSON body from any HTTP client:

```python
def next_step(status, headers, body):
    if status != 503:
        return "other"
    details = body["error"].get("details") or {}
    code = details.get("error_code")
    if code == "organization_data_location_unknown":
        return "stop"
    if code == "deletion_not_run":
        if headers.get("x-should-retry") == "true":
            return "backoff"
        return "stop"
    return "retry_as_after_timeout"
```

The last branch handles a 503 with no error code, where the delete might have run partly or fully.

A result of `"stop"` says nothing about what remains. "The delete was not run, and nothing was deleted." covers the failed request alone, and an earlier call may have taken out some sessions or the project itself. Check the project's state first.

The location error reads "Anthropic cannot establish where an organization's data is stored, so nothing was deleted." If the content still needs deleting after either stop, contact your Anthropic representative and include the `request-id` response header.